An email address built from a pattern, such as a standard email format, is labeled "inferred". One that came from a source confirming it, or a phone number confirmed the same way, is labeled "verified". When no route to the contact was found, the label is "unknown". Every contact row must carry one of these three levels, a rule that the lead-finder skill in Anthropic's Small Business plugin states under the heading "Contact confidence is not optional".